Someone who builds projects on the Rill business intelligence platform and wants an agent to help develop or query them can find a plugin for that purpose in the Claude marketplace. The listing summarizes it as "Skills for developing and querying projects in the Rill business intelligence platform", and the plugin is called simply Rill, after the platform it supports.